Five minutes without a request is enough to end a conversation thread that Anthropic is holding for a Messages API client. If an agent pauses longer than that after its last request, the thread has expired, and the client must send the entire conversation again to begin a new one. This 5-minute expiry is a rule of the message threads feature.